To trace a failed Claude Office add-in sign-in on Outlook for Mac, an admin turns to their organization's Entra sign-in logs rather than to Anthropic's. This applies to the `Tag: 9n156` dialog, which signals that the host's auth broker could not finish. As the Entra app guide in the claude-for-msft-365-install plugin explains, the dialog includes an identifier that those tenant logs can resolve and Anthropic's cannot, labelled Correlation Id.